Asking research questions from a phone or tablet is possible with Claude Science once its plugins have been added to Claude on a computer. A scientist who added them at a desk can, for example, carry on using them in a chat on a phone. When that scientist wants to explore the results in Claude Science's interactive viewers, the chat has to be opened on a computer.